# Tutorial: scheduling a cloud task in Claude Code on the web (2.1.334)

Claude Code 2.1.334, from December 1, 2026, widened the scheduling choices for cloud tasks in Claude Code on the web. This walkthrough covers creating a task and looking after it.

Start in the New scheduled task dialog and open the frequency menu. The release added two entries to it. One-time makes a cloud Claude Code task run once, and Custom puts it on a cron schedule.

Next, decide whether the task needs a repository. If you set it up manually on claude.ai/code without one, expect a Claude Code task that opens on claude.ai/code. The release made that the outcome for most new tasks of this kind, in place of Chat tasks.

If the task does need a GitHub repository and you belong to a Team or Enterprise organization, a limit may apply to which accounts can be linked. Owners received a Git providers setting in this release that restricts the GitHub organizations and personal accounts that can be linked to the organization. The setting starts out off.

Later maintenance involves two new prompts. Regenerating or deleting a scheduled task's API token asks for confirmation first. So does Rewind in a cloud session, where there was no Undo to fall back on; that prompt includes a "Don't show again" option.